"What would it take to get a real answer on whether we can patent this?" asks a research director whose lab has developed a new coating. He has a favorable first review in hand and wants to know what remains.

The `invention-intake` skill in Anthropic's ip-legal plugin, from the anthropics/claude-for-legal repository, spells out the answer in the notice it places on every output. According to the skill, a patentability opinion requires three things: a prior-art search, full claim construction, and the judgment of a registered patent attorney or agent.

The skill supplies none of these three. It does not search prior art or construct claims, and it calls its own work a first-pass screen by a non-specialist. For the research director, a favorable screen means the coating warrants a search and a registered practitioner's review.